When a deal owner and a lawyer need to work on the same contract review, they can edit it together inside Claude. The feature that supports this is Claude Docs. Access has to be granted first, because nobody else is able to open the doc before it has been shared with them; the Share button is where edit access is given.